**On my work PC, Claude Science said it "was not installed because the file could not be confirmed." But it's running. So it installed after all, right?**

It didn't. When the Claude Science desktop app on Windows shows that message, the copy you opened still runs, but it isn't installed. Downloading a fresh copy isn't an option, since the app is no longer offered for download: the standalone desktop app has closed and Claude Science is now part of Claude. If your IT team distributes the app at your workplace, ask them why the PC couldn't confirm the file. Access to the standalone app ended on December 16, 2026 (January 8, 2027 for Enterprise), and saved work can be added to Claude at claude.ai/move-claude-science.